A solo founder selling bicycle parts wants an agent to check supplier stock every morning before she wakes. She has no server of her own to trigger the job and would rather not rent one for a timer.

Scheduled deployments in Claude Managed Agents, launched around June 2026, cover this case. A deployment starts sessions (running instances of an agent) autonomously on a recurring cron schedule, with no external scheduler needed. Anthropic hosts the whole thing, and she sets it up with a single call to `POST /v1/deployments`.

She can recognize a deployment by its ID, which carries the prefix `depl_`. Should she later create one for each supplier or shop, the limit is 1,000 deployments per organization, and an organization that needs more contacts support.